Giving an AI assistant access to how a contract is structured is the stated job of one MCP server among the Claude marketplace's plugins. According to its listing, that access is both live and deterministic. The server comes from Definely, whose plugin is presented as structured contract review tools for legal teams, and the wording refers to AI assistants generally as the ones receiving the access.